Before signing off on a launch, Dmitri, an engineering director at a games studio, asks his team whether someone at the vendor will look over their endpoint's settings and flag mistakes.

No one will. According to the README of the Claude Tag custom gateway sample (anthropics/claude-tag-wif-gateway-sample), Anthropic does not review a customer's gateway configuration. The README names two safeguards: the connection check that the Claude Tag console runs when a gateway is connected, and the customer's own verification. The check sends two probes, one with a token for a control agent in the organization and one with a token whose subject names another organization. The team's verification is to ask Claude to call `GET /list-services` from a channel and confirm the result in the authorization log. The sample itself is unmaintained reference code, meant to be reviewed against the team's own security requirements before any production use.